An operations manager has Claude compile a shipping summary every weekday at dawn. When the company's model provider was unreachable for two hours one night, she expected to rerun the job by hand, as she had after earlier outages.

On Claude Desktop v4.16336.0 (2026-11-03) she may not need to. In third-party (3P) deployments, that release changed recurring scheduled tasks to keep retrying for up to about three and a half hours when the inference provider can't be reached. The earlier window was about one hour, so a two-hour outage now falls inside it.

Claude notifies her of the first failure and of the final outcome, which tells her whether the summary eventually ran. It also notifies her when tasks are waiting for her to sign in again.